**Q: We have no managed MCP servers. Can we still stop Code sessions from loading servers that users add with `claude mcp add`?**

Yes. Use the Claude Desktop on 3P key `strictPluginOnlyCustomization`. When its list holds `"mcp"`, Claude Desktop supplies Claude Code's setting of the same name to Code sessions as managed policy:

```json
{
  "strictPluginOnlyCustomization": ["mcp"]
}
```

The session then doesn't load MCP servers that users define on Claude Code's side, even if `managedMcpServers` lists no server. The key requires Claude Desktop 19.56994.0 or later. Update all devices first, because on an earlier version it can turn off other settings. A separately deployed Claude Code policy can replace it.